**`trigger`: working out the value for Claude Haiku 5.5**

`trigger` is the setting for compaction at a token threshold, and it defaults to 150,000. Claude Haiku 5.5 on the Messages API charges 5 times as much per token once a prompt passes 100,000 tokens, which happens before the default is reached. For this model, take 100,000, subtract the largest growth your prompt shows between requests, and set `trigger` a little below the result. In Anthropic's test with 10,000-token turns, 90,000 cost 70% less per request than the default.